A continue is a follow-up call on a Claude API message thread that sends only new messages. When a continue cannot go on, the entire conversation is uploaded again, and this takes longer than if no thread had been used. The application may never learn of it: an SDK helper can perform the resend, or drop the thread, with no error passed up to the calling code.